An open-source maintainer, Teresa, has a scan report listing several vulnerabilities in her library. She would like help writing the fixes, but she doesn't want anything changing her code before she has read it.

The Claude Security plugin for Claude Code works that way, because its patches aren't applied automatically. In a Git repository, Teresa follows these steps:

1. Run `/claude-security` again and pick **Suggest patches**.
2. Choose which findings to address.
3. Open the report's `patches/` folder, where the reviewed patches are written.
4. Read each patch's note.
5. From her shell, at the root of the repository, apply each patch she accepts with `git apply`.

Each accepted patch goes in its own pull request. Turning findings into patches requires Git, and the scan should have started from a clean working tree.